# Migration notes: moving an Anthropic TypeScript SDK service to the latest OTLP exporter

**Starting point.** A ticket-routing service calls Claude through the Anthropic TypeScript SDK and exports OpenTelemetry spans with `@opentelemetry/exporter-trace-otlp-http`. Its tracer provider, the object that creates spans and hands them to the exporter, comes from `@opentelemetry/sdk-trace-node`.

**What broke.** After a dependency update, importing the exporter failed with "Named export 'SeverityNumber' not found". Exporter versions from 0.300.0 need a newer `@opentelemetry/api` than `@opentelemetry/sdk-trace-node` allows.

**Stopgap.** The team kept `@opentelemetry/sdk-trace-node` for one release by installing an earlier exporter:

```bash
npm install @opentelemetry/exporter-trace-otlp-http@"<0.300"
```

**Permanent change.** Running the latest exporter means dropping `@opentelemetry/sdk-trace-node` in favor of four packages, then setting up the tracer provider again:

```bash
npm install @opentelemetry/api @opentelemetry/sdk-trace @opentelemetry/context-async-hooks @opentelemetry/core
```

**Check 1: spans still arrive.** If the SDK emits nothing after the swap, confirm that the provider is registered before the first Claude call, that the SDK was installed with `npm install @anthropic-ai/sdk@latest`, and that the environment variable `ANTHROPIC_OPEN_TELEMETRY` isn't `false`.

**Check 2: user labels survive.** The service sends a `user.id` entry in baggage (key-value pairs in the W3C `baggage` header) so that Claude API spans show which customer made a request. Every SDK except C# needs the W3C baggage propagator registered for this, and TypeScript needs a registered context manager as well, so the rewritten setup includes both. Two cases leave the attribute empty despite correct setup: the API drops an ID that contains an email address, and it sets no `user.id` when the organization has a HIPAA or FERPA data-handling restriction with Anthropic.